Pacing and stopping are separate jobs in the Messages API. For a guaranteed stop, `max_tokens` truncates a single response and returns `stop_reason: "max_tokens"`. For pacing, a developer can hand a supported model such as Claude Opus 5.6 a token target for the whole agentic loop. That target is a soft hint, so the model might occasionally go past it, and cost controls should not depend on the API cutting it off there. The beta feature is called task budgets, it requires the header `task-budgets-2026-03-13`, and its value goes in `output_config.task_budget`.